**An upgraded project with no tag value**

After an upgrade in which its tags weren't copied, a project's usage can show up in the Usage and Cost Analytics API with an ID but no tag value. That pattern is expected, and it means that the project lacked a value for the tag at the time of the usage. A different pattern, no project ID, always comes with no tag value as well. To see these cases in distinct rows, group the beta report (header `analytics-usage-cost-2026-08-24`) by both project and project tag.